The `claude-pr-steward-watching` label has different access rules for adding and removing. Adding it starts PR Steward, Claude's agent for GitHub pull requests, and takes write access to the repository. Removing it stops PR Steward, and any person GitHub allows to remove labels can do that. Starting or stopping PR Steward with a comment, such as `@claude steward` or `@claude stop`, also needs write access.